**Why gitignored files show up in Glob results**

Files listed in `.gitignore` still appear when Claude runs Claude Code's Glob tool, because Glob's default is to return all files that match. Making Glob honor the ignore patterns takes the environment variable `CLAUDE_CODE_GLOB_NO_IGNORE`, and the value to use is `false`, which reads as "turn off not ignoring." File autocomplete with `@` is unaffected by it; look to the `respectGitignore` setting for that.

```json
{
  "env": {
    "CLAUDE_CODE_GLOB_NO_IGNORE": "false"
  }
}
```